**Why the file ID sits several levels deep in an Agent Skills response**

Developers who ask Claude for a slide deck through the Messages API receive a reference to a file. The PowerPoint Agent Skill (a pre-built package of expertise for making presentations) builds the deck inside the code execution container and saves it there. The response includes a file ID, and the Files API accepts that ID for download.

The location of the ID follows from how Skills run. The code execution tool executes a Skill's code through its Bash sub-tool, so the relevant content block has the type `bash_code_execution_tool_result`. Files produced by the run are listed within that block as `bash_code_execution_output` items.

This Python SDK code walks down to them. Here `client` is an SDK client, and `response` comes from a request to `claude-opus-5-6` with the `pptx` Skill and the code execution tool enabled.

```python
import tempfile
from pathlib import Path

file_id = None
for block in response.content:
    if block.type == "bash_code_execution_tool_result":
        if block.content.type == "bash_code_execution_result":
            for output in block.content.content:
                file_id = output.file_id

if file_id:
    output_path = Path(tempfile.gettempdir()) / "renewable_energy.pptx"
    file_content = client.files.download(file_id=file_id)
    file_content.write_to_file(output_path)
```

Two type checks come before the ID is read. The outer one selects the Bash result block, and the inner one confirms that the block's content is a `bash_code_execution_result`. These are the result types that current code execution tool versions return.

The variable starts as `None`, so the download is skipped when the loop finds nothing. When an ID is present, `client.files.download` returns an object whose `write_to_file` method writes the deck to the chosen path, here the system temp directory.